Warehouse managers download a stock-count spreadsheet that Claude builds each night, and a separate import job reads those files the next morning. The developer has tested the current output carefully and worries that an update from Anthropic could change how the files are produced.

The spreadsheets come from `xlsx`, one of Anthropic's pre-built Agent Skills (managed folders of instructions, scripts and resources). Anthropic releases new versions of these Skills as updates are made, and each version is a date, such as `20251013`. Naming an exact version gives stability, while `"latest"` or an omitted `version` follows the newest release.

In Python, the Messages API `container` value takes this shape, using the dated version the team tested:

```python
container = {
    "skills": [
        {"type": "anthropic", "skill_id": "xlsx", "version": "20251013"}
    ]
}
```

The version is a string, so it stays quoted although it looks numeric. The request also needs the code execution tool.